**Q: Does the S&P Global funding-digest slide carry an AI notice? Optional or required?**

It is required. The funding-digest skill in the partner-built S&P Global plugin, published in Anthropic's anthropics/financial-services repository, marks its AI disclaimer as mandatory and says the report is incomplete without it. The disclaimer goes in the PowerPoint footer, displayed as a prominent yellow banner at the bottom of the generated slide. The wording is fixed: "Analysis is AI-generated — please confirm all outputs". The skill's own instruction on including it reads "This is not optional", so a deal flow slide that lacks the banner does not count as finished under the skill's rules.